The Forest Canopy theme, part of the theme-factory skill in Anthropic's anthropics/skills GitHub repository, has a palette of four colors, each with a hex code and a role. Forest Green, `#2d4a2b`, is the primary dark green. Sage, `#7d8471`, serves as a muted green accent, and Olive, `#a4ac86`, is the light accent color. Ivory, `#faf9f6`, is assigned to backgrounds and text.